`get-visual-embed-sdk-reference` is part of the ThoughtSpot Spottercode plugin, which is listed in the Claude marketplace. Its description reads "Guidance for embedding ThoughtSpot content in web applications using the Visual Embed SDK". It is the last of three reference components in the plugin, following `get-developer-docs-reference` and `get-rest-api-reference`, which cover general documentation and the REST API v2.